"My parcel never arrived." Owen, who builds support automation for a shoe retailer, can't draw a flowchart for this ticket. The number of lookups changes each time, and each finding changes the next move.

On Claude Platform, this is the kind of task an agent is for. With an agent, Claude picks each next step using the tools Owen gives it. He should choose one only for an open-ended task, where it's hard or impossible to predict how many steps are needed and the steps can't be written down ahead of time.

For the missing parcel, Claude looks up the order history and finds that it went to an old address. That leads it to read the policy articles on wrong addresses. It then issues a refund, which a person approves, or updates the ticket. Tickets with listable steps stay in a workflow.